`Deserialize()` and `Enumerate()` both parse a raw response in the Anthropic C# SDK, meaning a result from a call prefixed with `WithRawResponse`. `Deserialize()` is for non-streaming calls: after `Messages.Create`, awaiting it gives a `Message`. `Enumerate()` is for streaming calls such as `Messages.CreateStreaming`, and it gives an `IAsyncEnumerable`. Below, `client` is an `AnthropicClient` and `parameters` is the request's `Params` object.

```csharp
var single = await client.WithRawResponse.Messages.Create(parameters);
Message deserialized = await single.Deserialize();

var streamed = await client.WithRawResponse.Messages.CreateStreaming(parameters);
await foreach (var item in streamed.Enumerate())
{
    Console.WriteLine(item);
}
```